Pinterest Ads Optimizer - Automations.app is a plugin listed in the Claude marketplace on claude.com. According to its listing, it provides 12 read-only skills for Pinterest Ads. Those skills span eight areas: campaign audits, creative, keywords, Shopping, Performance+, attribution, budget pacing and testing. Among the included skills are `pinterest-ads-ab-test`, `pinterest-ads-attribution`, `pinterest-ads-audience-placement`, `pinterest-ads-budget-pacing`, `pinterest-ads-campaign-audit` and `pinterest-ads-catalog-shopping`.